**I'm planning something with a few screens and its own assets. If I use the `workiom-vibe-apps` part of the Workiom plugin for Claude, can the app have more than one page, and where does it end up running?**

Yes, it can have several pages. According to the plugin's Claude marketplace listing, `workiom-vibe-apps` generates what Workiom calls "vibe apps": self-contained static web apps made of one page or several, plus any assets they need. The finished app runs inside a Workiom tenant, at an address with this pattern:

```
{tenant}.workiom.com/vibe/{appId}/
```

Here `{tenant}` is a placeholder for the Workiom tenant that hosts the app, and `{appId}` is a placeholder for the app's ID.